# Decision guide: `/v1/tunnels` or `/v1/organizations/tunnels`?

The Claude API has two sets of endpoints for MCP tunnels, the tunnels that route traffic for Model Context Protocol servers. The Tunnels API lives at `/v1/tunnels`. The Admin API has older endpoints at `/v1/organizations/tunnels`.

**If you are writing a new integration,** use the Tunnels API. It supersedes the Admin API endpoints. A tunnel is created there with Create Tunnel, a `POST` to `https://api.anthropic.com/v1/tunnels`.

**If you already call `/v1/organizations/tunnels`,** those endpoints still work for now: they stay available during a migration window. Treat that window as time for moving your code to `/v1/tunnels`.

**If your project needs a fixed interface,** weigh the status of the Tunnels API. It is in research preview, and it may change with no deprecation period. Keeping tunnel calls in one small module limits how much code a change touches.

## What the move requires in headers

Create Tunnel accepts these headers:

| Header | Use with `POST /v1/tunnels` |
|---|---|
| `anthropic-beta` | Must carry `mcp-tunnels-2026-06-22`, which the Tunnels API requires |
| `anthropic-version` | Optional string, for example `2026-10-21` |
| `anthropic-workspace-id` | Optional string |

When porting a call, change the path and add the beta value together:

```bash
-H 'anthropic-beta: mcp-tunnels-2026-06-22'
```

Changing only the path leaves the request without the header that the research preview depends on.